**When "from" and "to" get swapped**

Users of an architecture firm's admin console sometimes enter the later date first when browsing local sessions, the sessions that run on users' machines. The console expects an empty list, but the Claude Compliance API returns a 400 `invalid_request_error`:

```text
created_at.lt must be strictly after created_at.gte.
```

`GET /v1/compliance/apps/sessions/local` checks the range whenever a request has both a lower bound (`created_at.gte` or `created_at.gt`) and an upper bound (`created_at.lt` or `created_at.lte`). The upper bound must be after the lower one. Equal bounds pass only for `created_at.gte` paired with `created_at.lte`.

The console can compare the dates before sending and put the later one in the upper bound, or omit one bound entirely:

```text
GET /v1/compliance/apps/sessions/local?created_at.gte=2024-03-01T00:00:00Z&created_at.lt=2024-03-08T00:00:00Z
```